The cold-start-interview skill in Anthropic's privacy-legal plugin (anthropics/claude-for-legal) sets a strict rule for probing integrations. Claude is to report ✓ only if an MCP (Model Context Protocol) tool call actually succeeded. Connectors that are configured but untested get ⚪, together with a one-line how-to for confirming them. Reporting ✓ on the basis of `.mcp.json` declarations alone is forbidden, because the skill says it misleads users into thinking something is wired up when it isn't.